An on-call engineer at a software company is writing a plan for the day the AI provider behind their product goes down for hours. He wants a real example of a team that changed models in the middle of an incident. Assembled, the support operations company behind Assembled Assist, did this. During a critical outage at a competitor, Assembled needed to switch its platform quickly to keep serving its enterprise customers, and it switched to Claude in 20 minutes, according to Anthropic's case study. Co-founder John Wang described the move: "We moved all LLM workflows over to Claude in real time, which was huge for us because we could ride out a five to six hour outage without disrupting our customers." An LLM is a large language model.